Renaming databases during a backup restore of self-hosted Claude Managed Agents on Kubernetes has to wait until the server pods are gone. With the dispatcher (the sandbox manager) and the sandbox pods already stopped, bring the server Deployment in the `cma-server` namespace down to zero replicas and block until its pods disappear. Put that Deployment's name in `$server` beforehand.

```bash
kubectl -n cma-server scale deployment/$server --replicas=0
kubectl -n cma-server wait --for=delete pod -l anthropic.com/role=server --timeout=90s
```